**A warning appears, but the session keeps going**

Tomás, a data engineer at a shipping company, connects Claude Desktop to an analytics server over SSH. His admin told him that unsandboxed sessions get blocked, so he is puzzled to see a sandbox warning while his session carries on.

The cause is Claude Code's `sandbox.excludedCommands` setting. In a Claude Desktop SSH remote session, where Claude Code runs on the host, the sandbox doesn't cover any command listed there.

His admin set `sshHostSandboxUnavailable` to `refuse`, which stops Code sessions over SSH on a host where the policy's sandbox can't start. Excluded commands don't trigger that refusal. Under `refuse`, Claude Desktop shows the `overridden` warning where Claude Code reports such commands, and the session continues. The listed commands on Tomás's server therefore stay outside the sandbox even though `refuse` is set.